**How to print a thinking summary and the answer with the Python SDK**

This procedure streams a response from Claude Opus 5.6 (`claude-opus-5-6`) through the Claude API and prints a summary of the model's reasoning, followed by its answer.

1. Create a client and open a stream with `client.messages.stream`.
2. Pass `thinking` with `type` set to `"adaptive"` and `display` set to `"summarized"`.
3. Loop over the events, printing a label when a block begins and content when a delta, meaning an incremental piece of a block, arrives.

```python
client = anthropic.Anthropic()

prompt = (
    "A $120 jacket is 25% off, and I have a $15 coupon. "
    "Sales tax is 8%. Which should the store apply first for "
    "the lowest total, and what do I pay?"
)

with client.messages.stream(
    model="claude-opus-5-6",
    max_tokens=16000,
    thinking={"type": "adaptive", "display": "summarized"},
    messages=[{"role": "user", "content": prompt}],
) as stream:
    for event in stream:
        match event.type:
            case "content_block_start":
                print(f"\n[{event.content_block.type}]")
            case "content_block_delta":
                delta = event.delta
                match delta.type:
                    case "thinking_delta":
                        print(delta.thinking, end="", flush=True)
                    case "text_delta":
                        print(delta.text, end="", flush=True)
```

The inner `match` separates the two kinds of content. A `thinking_delta` holds summary content in `delta.thinking`, whereas a `text_delta` holds answer content in `delta.text`. Both come wrapped in `content_block_delta` events, so `delta.type` is what tells them apart.

Expect a wait when you run this. Claude Opus 5.6 delivers its summary only once the reasoning has finished, and Claude Sonnet 5.6 does the same, so the program prints the summary after a pause. If people should see status during that time, use thinking titles.